**Q: I'm pretty new to all this and honestly not sure where I'd start. If I add the Jobber plugin to Claude, what would I actually use it for on a normal workday?**

The Jobber plugin's listing in the Claude marketplace suggests four uses. You can ask Claude what needs your attention in your Jobber account. You can check who owes you money. You can plan upcoming work. And you can turn an email from a customer into a quote that is ready for you to review. The listing's wording for that last one is "a ready-to-review quote," which fits its statement that you review and approve changes before they are made.